**Q: I'm new to the Compliance API. How can I see when a desktop extension was approved for our organization, or when that approval was taken away?**

Look for two activity types in the Compliance API activity feed, which you query with `GET /v1/compliance/activities`. When a desktop extension is added to an organization's allowlist, the feed records `desktop_extension_allowlisted`. When it is taken off that allowlist, the feed records `desktop_extension_removed_from_allowlist`.

Each of the two has an `extension_id` string holding the DXT extension ID, which lets you follow one extension across additions and removals. The `actor` field tells you who made the change. This request returns both types:

```
GET /v1/compliance/activities?activity_types[]=desktop_extension_allowlisted&activity_types[]=desktop_extension_removed_from_allowlist
```